**Choosing how to take part in the Claude Community**

Anthropic offers several ways into the Claude Community, and the right one depends on what you want to do.

If you want to organize people in your city, look at becoming a Claude Community Ambassador. The role consists of building and leading the local Claude Community, with Anthropic's support. Ambassadors are also the hosts of Claude Community Events, which run globally.

If your interest lies in initiatives driven by students, the Claude Campus Program is the matching path. Participants in a Claude Campus Program lead student-driven AI initiatives, and Anthropic supports that work as well. Both roles involve leadership and both come with backing from Anthropic; they differ in focus, with one centered on a city and the other on student-driven projects.

If you have already built something with Claude and want more people to see it, you can share the project so that it is considered for a feature on Claude's social channels or marketing. Sharing a project puts it up for consideration, which is not the same as a promise that it will be featured.

If you mainly need answers or conversation, join the Claude Discord. It is an online space for builders where you can get help in real time, post your projects, and take part in active discussions with thousands of developers.